**How should my Skill's files be laid out before uploading?**

*New to this. My Skill has a few helper files, some in one folder and some in another, and the SKILL.md sits in a subfolder. Can I upload them like that to the Claude API?*

That layout breaks both rules of the beta Create Skill endpoint (`POST /v1/skills`). First, every file you send in `files[]` has to belong to one shared top-level directory, so two separate top-level folders are not allowed. Second, the upload must contain a `SKILL.md` file, and it has to be at the root of that shared directory. A `SKILL.md` nested one level down does not satisfy this. Gather everything under a single directory, move `SKILL.md` to its top, and then upload.